**Q: First time rotating a cert we signed ourselves for an MCP tunnel in Claude Enterprise. Could someone give me the sequence, start to finish?**

Renewing your own server certificate takes four steps, in this order:

1. **Issue.** From your certificate authority (CA), create a new `tls.crt` and `tls.key` that meet the server certificate requirements.
2. **Check.** Run the server certificate check on the new files, and continue only if it passes.
3. **Write.** Put both files on each install of the tunnel.
4. **Confirm.** Read the `mcp-proxy` log on each install and look for `TLS certificate reloaded`. If Helm pods are in `Init`, delete them so that they restart, and skip this log check.

The proxy loads the new certificate with no restart.